**Three permissions to gather before starting**

Access to Amazon Bedrock, the ability to manage IAM Identity Center, and the AWS Marketplace permissions named in AWS's model access documentation: an administrator's AWS role must have all three. They are the prerequisites for the AWS setup steps that come with deploying Claude Desktop on 3P with Amazon Bedrock. Those steps are carried out once, no matter which authentication approach was picked.